Luis builds training tools for a sales team and needs a written version of a product roadmap presentation. Asking for a summary is his current habit, but he wants text that follows the deck slide by slide.

The Claude Cookbook recipe "Working with charts, graphs, and slide decks" recommends having Claude narrate the deck sequentially from start to finish. It describes this as passing Claude the current slide and its prior narration. The recipe's sample code, written with the Anthropic Python SDK and `claude-sonnet-5-5`, is simpler than that description: it sends the entire PDF with one narration prompt and asks for everything at once, ending with "Show the full response in a single message." With `base64_string` holding the encoded PDF and `prompt` the narration instructions, the Claude API message is:

```python
messages = [
    {
        "role": "user",
        "content": [
            {
                "type": "document",
                "source": {
                    "type": "base64",
                    "media_type": "application/pdf",
                    "data": base64_string,
                },
            },
            {"type": "text", "text": prompt},
        ],
    }
]
```